**When `reach` is worked out**

`reach` on a Plugins API Plugin version is normally determined when the version is stored, using the rules in force at that time. An older version can therefore differ from what the same files would get today. It can be `null`; it can be `contained` where today's result would be `privileged`, `remote` or `null`; or it can be `privileged` where today's result would be `contained` or `remote`. The Plugins API is limited to Claude Enterprise, with no access for Claude Console or HIPAA-readiness organizations.